Progress updates can also report an interruption. Normally each one is a short note that introduces the next tool call, but a response that gets cut off can end with an update saying so. This holds for supported models such as Claude Sonnet 5.5 on the Messages API, where the display of updates is in beta. An app that renders updates as a status line may therefore show that cutoff note last.